**Briefing: the Human Resources plugin for Claude, with its review and pay examples**

Human Resources is a plugin in the Claude marketplace on claude.com. Its listing describes it as a way to streamline people operations and names five areas: recruiting, onboarding, performance reviews, compensation analysis and policy guidance. According to the listing, the plugin also helps maintain compliance and keep a team running smoothly. It is added through a button labeled "Add to Claude."

Two of those five areas are performance reviews and compensation analysis, and the listing gives a sample prompt for each.

Under the heading Performance Review, the sample reads: "Draft a performance review summary based on this quarter's goals and feedback." The request names a document to produce, the review summary. It also names two things to base that document on, the quarter's goals and the feedback.

Under Compensation Analysis, the sample reads: "Benchmark our senior engineer compensation against market data." This prompt asks for a comparison. One side is what the organization pays for a single role, senior engineer, and the other side is market data.

The two samples differ in the kind of work they request from the Human Resources plugin. In the first, the verb is "draft" and the scope is one period, the current quarter. In the second, the verb is "benchmark" and the scope is one job level.